Three weeks before a product launch, a marketing manager has a pile of connected jobs: announcement copy, a customer email, and talking points for sales. He would rather describe the whole launch once than open a separate chat for each job and check them one by one.

The new Claude Projects, in beta on Team and Enterprise plans as of November 30, 2026, is built for this pattern. He sends the related work in one conversation. Claude splits it into threads, which are separate lines of work within the project, and runs them in parallel. Claude also tells him what needs his input, so he knows where to step in. Anthropic's changelog illustrates the flow with Claude answering a single launch request by starting three threads in a project.